**Can I get each user's Claude token usage day by day rather than as one lump?**

Yes. Add `bucket_width` to the legacy Claude Enterprise endpoint `GET /v1/organizations/analytics/user_usage_report`. It sets the time-bucket granularity and accepts `1d`, `1h` or `1m`. Each user then gets one row per time bucket in which they had usage, and every row has its `starting_at` and `ending_at` populated.

Setting `bucket_width` makes the `ending_at` query parameter required. With `bucket_width="1m"`, the range may span at most 24 hours. The time bucket counts toward `limit`, so one page can hold multiple rows for the same user.

```
GET /v1/organizations/analytics/user_usage_report?starting_at=2026-03-01T00:00:00Z&ending_at=2026-03-08T00:00:00Z&bucket_width=1d
```